**How long the Receipts plugin takes**

Receipts is the Claude Code plugin that generates a personal impact report from the user's own session transcripts. According to its README, a run takes a few seconds, and the time depends on how much history is covered. The README puts it at about 1 second for a week of history and 5 seconds for a year.